`/desktop` and `claude --desktop` are the slash-command and command-line forms of a Claude Code feature that version 2.1.334 added on Windows computers with Arm processors. The first is typed inside a Claude Code session, and the second is run from the shell:

```
claude --desktop
```

The changelog lists this as a Windows entry. The next release, 2.1.335, added both forms on Linux desktops.